On her first day with a new laptop, Sofia launches Claude Code and gets the error "Could not load the default credentials". Her company routes Claude through Google Cloud's Agent Platform (formerly Vertex AI), so the fix lies in how the machine authenticates to Google Cloud.

One route is to set up Application Default Credentials with the Google Cloud SDK:

```bash
gcloud auth application-default login
```

The other route uses a service account. If Sofia has been given a service account key file, she points the `GOOGLE_APPLICATION_CREDENTIALS` environment variable at its path:

```bash
export GOOGLE_APPLICATION_CREDENTIALS='/path/to/key.json'
```

The path shown is a placeholder for wherever her key file is stored.